Output-shape specification is the prompt technique for shortening visible responses on the Claude API. The prompt states the exact form that the answer should take and ideally includes an example of it, which cuts output tokens. A prompt might ask for one line per finding and then show a sample line. The technique targets visible text, while reasoning length is controlled by the effort parameter.